`POST /v1/agents` and `POST /v1/sessions` are the two cURL calls, made in that order, behind a code-review setup in Claude Managed Agents (beta `managed-agents-2026-04-01`). The first defines the agent's model, system prompt and tools and returns an ID such as `agent_abc123`. The second starts a session for that agent with this body:

```json
{
  "agent": { "type": "agent", "id": "agent_abc123", "version": 1 },
  "environment_id": "env_abc123",
  "async_tools": { "type": "enabled" },
  "title": "Code review session",
  "resources": [
    {
      "type": "github_repository",
      "url": "https://github.com/owner/repo",
      "mount_path": "/workspace/repo",
      "authorization_token": "ghp_...",
      "checkout": { "type": "branch", "name": "feature-branch" }
    }
  ]
}
```

The order is fixed because a session needs an agent that already exists.